An account executive is moving to another department, and Grace, who administers the team's tools, has two handover chores. She must make the replacement the listed host of a recorded conversation, and she wants to see the playlist that the departing colleague kept.

Each chore maps to one operation in the Zoom Revenue Accelerator API:

```
PATCH /zra/conversations/{conversationId}/update_host
GET   /zra/users/{userId}/conversations/playlists
```

The PATCH request updates a conversation's host ID; its operation ID is `UpdateConversationhostid2NewHostidByConversationId`. The GET request gets a user's playlist and has the operation ID `getUserPlaylists`. The first path is keyed by conversation ID and the second by user ID, so Grace needs both values. These endpoints are listed in the Revenue Accelerator reference of the Zoom plugin, a partner-built Claude plugin in the anthropics/knowledge-work-plugins repository, where their older `/iq/` forms are marked deprecated.